A project manager holds a finished license memo and wants to treat it as clearance to ship on Friday. Two packages in it are marked strong copyleft, and one has no known license.

The memo is not clearance. The `oss-review` skill in Anthropic's `ip-legal` plugin (anthropics/claude-for-legal) describes its output as a first-pass classification. Its stated reason is that copyleft analysis depends on the deployment model, the degree of linking, the jurisdiction, and sometimes legal questions that have not been tested in court, notably AGPL's "interacts over a network" and GPL-3.0's patent clause.

Anything classified as strong copyleft or license-unknown goes to an attorney before the dependency ships or the code is released, so all three packages need an attorney's evaluation first. In the skill's words: "The skill reports what it found; the lawyer decides what to do."